**Granting write access to a path in sandbox mode (TypeScript Agent SDK)**

Suppose an agent built with the TypeScript Agent SDK runs its commands in the sandbox and a build step has to write to an output directory. Write access is granted by listing a file path pattern for that location in the sandbox's filesystem configuration. The list starts out as `[]` unless you fill it. The property for this is `allowWrite`, one of the four fields of `SandboxFilesystemConfig`, placed under `sandbox.filesystem`.

```typescript
import { query } from "@anthropic-ai/claude-agent-sdk";

for await (const message of query({
  prompt: "Build and test my project",
  options: {
    sandbox: {
      enabled: true,
      filesystem: { allowWrite: ["/var/tmp/artifacts"] }
    }
  }
})) {
  if ("result" in message) console.log(message.result);
}
```